Rate-limit responses (429) and server-side failures (5xx) from the Claude API are retried automatically by the Anthropic SDKs, with exponential backoff between attempts. By default the SDKs make up to two retries. A developer who wants more or fewer attempts can adjust the built-in behavior through a single setting, `max_retries`, whose default is written `max_retries=2`.